**Magic numbers scattered through a screenplay tool**

Three files in a screenplay-editing app each hold a constant for how much text Claude Sonnet 5 can take in or produce, and two of them disagree. A new maintainer cannot tell which one someone copied correctly.

Claude Platform provides the Models API for this job: it lets code query a model's limits and capabilities programmatically. The maintainer can look up Claude Sonnet 5, whose ID on the Claude API is `claude-sonnet-5`, and let the answer feed a single shared setting that replaces the three constants.

As a sanity check, Claude Sonnet 5 has a 1M-token context window and a 128K-token max output on the synchronous Messages API. Because Claude Sonnet 5 is a legacy model and a move to Claude Sonnet 5.6 is worth considering, a lookup also saves retyping numbers later.